**Leaving a PHP credential argument unset: `null`, not an empty string**

To mark a credential as absent when building a Claude API client in PHP, use `null` or omit the argument. A blank value does not have that meaning in the SDK release for API version `2026-10-21`. Code that substitutes `''` for a missing key ends up with a client whose requests carry no credential, because `Anthropic\Client` regards an empty string as something you passed.

```php
new Client(apiKey: null); // counts as not passed
new Client(apiKey: '');   // counts as passed, no credential is sent
```